Since a recent update, a game developer has seen garbled lines in Claude Code's terminal display, and she can't tell whether her terminal or Claude Code is responsible.

A rewritten terminal renderer is rolling out in Claude Code, and `CLAUDE_CODE_NEW_RENDERER` (v2.1.326 or later) lets her test whether it causes the problem. The value `0` opts out and `1` opts in.

```bash
export CLAUDE_CODE_NEW_RENDERER=0
claude
```

If the display is clean after opting out, she can narrow things further on v2.1.341 or later. `CLAUDE_CODE_NEW_PAINTER` chooses the painting code inside the rewritten renderer: `0` for the earlier code, `1` for the rewritten code.

```bash
export CLAUDE_CODE_NEW_RENDERER=1
export CLAUDE_CODE_NEW_PAINTER=0
claude
```

This second run keeps the rewritten renderer on while using the earlier painting code.